**Glossary of Claude API credential terms**

**Credential.** The thing attached to every Claude API request that tells the API who is calling. The caller might be you, or it might be a service account in your organization. The four calling methods defined here are for accounts and organizations in the Claude Console (`platform.claude.com`).

**Short-lived access token.** What your code receives under CLI sign-in, Workload Identity Federation, and App Attest. Each token is for one workspace in your organization. With these three methods nobody creates, copies, or rotates a key.

**CLI sign-in.** The method for your own computer, through the `ant` command-line tool. Calls made with it act as you, the person who signed in.

**Service account.** An identity in an organization that has a name and is not a person.

**Workload Identity Federation.** The method for CI, or for a server or cluster that has an identity provider. Code using it acts as a service account.

**App Attest.** The method for an iOS or macOS app. Its token reaches Messages and token counting, in one workspace.

**Developer API key.** The method for a server with no identity provider, or for a tool that asks for a key. It alone among the four can reach several workspaces, though it can also reach just one.

**Admin API keys and tokens.** Credentials for a different job: managing the organization, for example inviting members or reading usage. Choose among the four methods above when the goal is to call Claude, such as sending a message, and turn to the admin credentials when the goal is to run the organization.